**Restore conversation for rewound messages that came back in Claude Code**

**Restore conversation**, an option in the Claude Code rewind menu, removes rewound messages that have returned. They can return when you exit after a rewind without sending another prompt. The fix goes in this order:

1. Run `/rewind` in the session.
2. Select the prompt you rewound to.
3. Choose **Restore conversation**.
4. Send Claude a prompt before you exit.

Any files you restored stay as the rewind left them.